To turn an ordinary PHP class into a schema for Claude's structured outputs (responses that follow a JSON schema), the Anthropic PHP SDK has the developer add an interface and a trait. An `Address` class with one `string` property, `$street`, shows the pattern. The interface is `Anthropic\Lib\Contracts\StructuredOutputModel`, and the trait is `Anthropic\Lib\Concerns\StructuredOutputModelTrait`.

```php
use Anthropic\Lib\Concerns\StructuredOutputModelTrait;
use Anthropic\Lib\Contracts\StructuredOutputModel;

class Address implements StructuredOutputModel
{
    use StructuredOutputModelTrait;

    public string $street;
}
```